**rules.json and upsertRule compared: types and filters**

The TRES Finance plugin's tres-erp-rule-suggestions skill uses two formats for an ERP rule. rules.json is the draft format, and `upsertRule` is the input used to apply a rule to Tres Finance through the tres-finance MCP server. Some fields are renamed or reformatted between the two, and others need data looked up from the `erp` entity.

| rules.json | upsertRule | What changes |
|---|---|---|
| `is_default: true` | `type: "DEFAULT"` | A flag becomes a type |
| `is_default` false or absent | `type: "CUSTOM_RULE"` | A flag becomes a type |
| `is_ignore: true` | `isIgnore: true` | Renamed |
| `conditions.tags` | `filters.tags` | Formatted as `[{"id": "TAG", "name": "TAG"}]` |
| `conditions.asset_class` | `filters.assetClassNames` | Adds `id`, `symbol` and `isVerified` from `erp.assetClassNames` |
| `conditions.wallets` | `filters.wallets` | Adds `id`, `address` and `parentPlatform` from `erp.wallets` |

An asset class `id` encodes verification status. It takes the form `Name#verified` or `Name#unverified`, for example `Ethereum#verified`.

The `erp` entity behind the last two rows is one of six to which the tres-finance MCP server needs read/write access. The remaining five are `internalAccount`, `integrationAccount`, `subTransaction`, `transaction` and `report`. The server also needs permission for `graphql_query` and `graphql_mutation` to execute GraphQL queries and mutations, and for `get_viewer` to identify which organization is connected.